All of a beekeeping journal app's error handling lives in HTTP middleware that reacts to non-200 statuses, yet an occasional hive report reaches the database malformed. The app uses structured outputs on the Claude API with a model later than Claude 5.5, where a response that misses its schema can end with `schema_enforcement_failed`. That outcome isn't an error, and the status code is 200, so the middleware lets it through.

The signal is in `stop_reason`. On a stream, the `message_delta` event carries it. `stop_details` adds nothing: it is `null`, which appears as `None` in Python, `nil` in Ruby and `Optional.empty()` in Java. The fix is a `stop_reason` check before parsing. Amazon Bedrock, message threads, batch results and OpenAI SDK compatibility change what arrives, so each needs its own handling.